**Q: My manager said "use Fable for the hard jobs and the normal model for everything else." What ids do those translate to in Go?**

For Claude API code in Go, the recommended default is Claude Opus 5.6, whose id is `"claude-opus-5-6"`. That covers the "normal" jobs. When someone asks for Fable, or for the most powerful model, the id is `"claude-fable-5-2"`.

Both are plain strings, because the Go SDK's `anthropic.Model` type is an alias for `string`. You can choose between them in ordinary code and assign the result to the `Model` field of `anthropic.MessageNewParams`:

```go
model := "claude-opus-5-6" // default
if hardJob {
    model = "claude-fable-5-2" // Fable
}
```

Here `hardJob` is your own boolean.